During pairing on a dental lab's order-tracking agent, a junior developer types `session_id=work.id` and moves on. Her colleague suspects the wrong value is going in.

He is right. In the Python SDK for Claude Managed Agents (beta), each work item that the self-hosted queue poller yields feeds three different arguments of `handle_item()`. The item's own identifier, `work.id`, is `work_id`. The session identifier is one level down, at `work.data.id`, and becomes `session_id`. The per-session secret, `work.secret`, becomes `work_secret` and lets the worker mount the session's memory stores. The method is called on a worker created with a working directory:

```python
await client.beta.environments.work.worker(workdir="/workspace").handle_item(
    work_id=work.id,
    environment_id=environment_id,
    session_id=work.data.id,
    environment_key=environment_key,
    work_secret=work.secret,
)
```

The remaining two arguments come from `ANTHROPIC_ENVIRONMENT_ID` and `ANTHROPIC_ENVIRONMENT_KEY`.